**`ANTHROPIC_DEFAULT_MODEL` in Claude Code**

`ANTHROPIC_DEFAULT_MODEL` is an environment variable that Claude Code 2.1.236 added on August 19, 2026. It sets the model that new sessions start on. A model chosen with the `/model` command still overrides the variable, and that choice persists across restarts. This is the point on which it differs from the `ANTHROPIC_MODEL` environment variable, which does not give a `/model` pick that treatment.